The roll-forward skill in Anthropic's anthropics/financial-services repository defines a schedule that opens with the beginning balance per the prior-period close (X) and closes with the ending balance per the general ledger (GL) at period end (Y). Six movement lines sit between them, the last being foreign exchange (FX) translation:

```
Beginning balance (per prior-period close)      X
  + Additions / new activity                    A
  + Accruals booked this period                 B
  − Reversals of prior accruals                (C)
  − Payments / settlements                     (D)
  ± Reclasses / adjustments                     E
  ± FX translation                              F
Ending balance (per GL at period end)           Y
```